**Q: Claude Code is warning me about critical memory usage, but I'm hours into this conversation and don't want to lose it by restarting. Am I stuck?**

No, restarting doesn't mean abandoning the conversation. The warning appears when the session's heap memory passes 2.5GB, and the way to free that memory is to restart Claude Code and then run:

```
claude --continue
```

This resumes your conversation in a fresh process.

There's a second option with a condition attached. Outside fullscreen rendering, running `/compact` also frees memory. If you're using fullscreen rendering, go with the restart and `claude --continue`. The warning clears once memory use falls back below 2.5GB.